An undecided request for a directory connector has `status` set to `pending` and a null `resolved_at`. Once someone decides, `status` becomes `approved` or `denied` and `resolved_at` holds the RFC 3339 time of the decision. The decision itself is identified by `resolution_id`, an `rsln_`-prefixed ID that is null in the same cases as on a Connector Request. These fields appear in entries returned by List Connector Request Requesters, part of the Claude API's Connectors API, a Claude Enterprise beta that excludes organizations with HIPAA readiness enabled.